A test that cancels a Claude Message Batch from Go and then expects the text `"canceled"` has the wrong expectation. When the cancel request succeeds, the batch that comes back reads `"canceling"`. Message Batches are Messages API requests processed asynchronously, and the value in question is the `ProcessingStatus` field of the object that `client.Messages.Batches.Cancel` returns in the Claude Go SDK.

```go
b, err := client.Messages.Batches.Cancel(ctx, batch.ID, anthropic.MessageBatchCancelParams{})
if err != nil {
    log.Fatal(err)
}
fmt.Println("status after cancel:", b.ProcessingStatus) // status after cancel: canceling
```